**Surely network failures and HTTP error responses need separate `rescue` clauses when calling Claude from Ruby?**

A single clause can cover both. The Anthropic Ruby SDK raises a subclass of `Anthropic::Errors::APIError` in two situations: when it can't connect to the Claude API, and when the API answers with an error response in the 4xx or 5xx range. Rescuing the parent class catches either kind:

```ruby
anthropic = Anthropic::Client.new

begin
  anthropic.messages.create(
    max_tokens: 1024,
    messages: [{role: "user", content: "Hello, Claude"}],
    model: Anthropic::Model::CLAUDE_OPUS_5_6
  )
rescue Anthropic::Errors::APIError => e
  warn "Claude request failed: #{e.class}"
end
```

The class of the raised exception is one of the subclasses, which the example prints.